# Worked example: why `curl` connects but `/v1/models` is refused

In the NVIDIA OpenShell demo in anthropics/claude-quickstarts, a Claude Managed Agents session runs this command in its sandbox:

```sh
curl -sS https://api.anthropic.com/v1/models
```

OpenShell's network log shows two decisions, with timestamps removed:

```
NET:OPEN [INFO] ALLOWED /usr/bin/curl(0) -> api.anthropic.com:443 [policy:claude_managed_agents engine:opa]
HTTP:GET [MED] DENIED GET http://api.anthropic.com:443/v1/models [policy:claude_managed_agents engine:l7] [reason:L7_REQUEST deny GET api.anthropic.com:443/v1/models reason=GET /v1/models not permitted by policy]
```

**The connection.** `NET:OPEN` is the ruling on program, host, and port. The one rule under `network_policies` in `policy.yaml` names `/usr/local/bin/ant`, yet `curl` is allowed. The `binaries` list matches the connecting program or any of its parents, and the `ant` worker started the agent's shell, which started `curl`. Naming `ant` therefore does not separate worker from agent.

**The inspection.** To see the method and path, OpenShell decrypts the HTTPS request, and `curl` trusts its certificate through `SSL_CERT_FILE` and equivalents set in the sandbox, as `ant` and `git` do. Requests bound for Anthropic are re-encrypted, and OpenShell sees the session token along the way. The `http://` in the log signals decryption, while the connection to Anthropic is still TLS.

**The request.** `HTTP:` is the ruling on one request inside an allowed connection. The rule covers six method and path pairs on `api.anthropic.com:443`, the ones `ant beta:worker run` calls for an agent with no skills and no memory store. `GET /v1/models` is not among them, and with `enforcement: enforce` it gets a 403. OpenShell's default, `audit`, would have logged the violation and passed the request on.